An accountant at a loss-making logistics startup needs to show what its unused tax losses are worth on the balance sheet and how the yearly change is treated. The 3-statement-model skill, in the model-builder agent plugin of Anthropic's anthropics/financial-services GitHub repository, covers this in its formula reference with a deferred tax asset (DTA) for the net operating loss (NOL) carryforward:

```
DTA - NOL Carryforward = Ending NOL Balance × Tax Rate
ΔDTA = Current DTA - Prior DTA
  (Increase in DTA = non-cash benefit on CF)
  (Decrease in DTA = non-cash expense on CF)
```

The asset equals the ending NOL balance times the tax rate, and ΔDTA is the current asset less the prior one. On the cash flow statement (CF), an increase is a non-cash benefit and a decrease is a non-cash expense. At an assumed 25% tax rate, an NOL balance that grows from 400 to 600 lifts the DTA from 100 to 150, a ΔDTA of 50 and a non-cash benefit.